**Who can see flagged conversations from any workspace?**

Prompts and responses of flagged messages are readable across a whole organization on Claude Models on Google Cloud (Anthropic managed), whichever workspace they belong to. The audit record of such a read is written to Data Access logs, a log type that Google Cloud leaves off until it is enabled. The IAM permission behind this access is `complianceReviewItems.get`, part of the Safety Cases API. Anyone granted `roles/claude.admin` receives it, and the other two predefined roles do not include it.